**Showing an agent's reply while it is still being written**

A chat-style interface built on Claude Managed Agents can show the agent's message as it grows, using live previews. The preview arrives as deltas, partial updates that the Anthropic Go SDK assembles into the text so far. A Go client asks for them at the moment it opens the session's event stream through the beta API, by naming the `agent.message` delta type in `EventDeltas`.

```go
params := anthropic.BetaSessionEventStreamParams{
    EventDeltas: []anthropic.BetaManagedAgentsDeltaType{"agent.message"},
}
stream := client.Beta.Sessions.Events.StreamEvents(ctx, session.ID, params)
```